Anthropic's `k12-lesson-differentiation` skill, which adapts an existing lesson into tiered versions, sets an order of work for English language arts (ELA) lessons that a teacher uploads or links. Claude is told to read the uploaded file, or fetch the URL and read its content, first. It then confirms the grade level, the ELA strand (reading, writing, or combined), the standard, the learning objective and the lesson structure, and identifies any text or texts the lesson uses.